The 5-minute prompt cache on its own, with nothing refreshing it during waits, grew far more expensive as pauses multiplied in Anthropic's 20-issue triage tests on the Claude API. Mean cost per session, in USD:

| Pause schedule | Claude Fable 5.1 | Claude Fable 5.2 |
| --- | --- | --- |
| No pauses | $2.42 | $2.18 |
| 10% of turns paused | $4.50 | $4.16 |
| Every turn paused 6 minutes | $22.89 | $20.36 |

The Claude Fable 5.1 means come from August 26, 2026, at launch prices; Claude Fable 5.2 was priced at list.